# Estimating exercise: token counts on Claude Sonnet 5.6

**Problem.** A Messages API job sends a fixed contract template that measures 20,000 tokens on Claude Sonnet 4. Roughly how large is the same text on Claude Sonnet 5.6, and does the bill go up?

**Token count.** Identical text yields about 30 percent more tokens on Claude Sonnet 5.6 than on Claude Sonnet 4. The estimate is 20,000 × 1.3, or about 26,000 tokens. The same factor applies when the starting model is Claude Sonnet 4.6, Claude Sonnet 4.5 or Claude Haiku 4.5.

**Price direction.**

| Starting model | Token count for the same text | Price per token on Claude Sonnet 5.6 |
| --- | --- | --- |
| Claude Sonnet 4.6, 4.5 or 4 | About 30 percent more | Lower |
| Claude Haiku 4.5 | About 30 percent more | Higher |

For the three Sonnet models the two effects pull in opposite directions, so the answer needs the actual prices. For Claude Haiku 4.5 both effects point upward.

**What the arithmetic omits.** The job never set `thinking`. On Claude Sonnet 5.6 it runs with thinking anyway, since thinking is always on, and this ranks as the biggest change from all four models in the table. The multiplication covers only the fixed text. Effort, set with `output_config={"effort": "medium"}` in the Python SDK, is the only request parameter that controls how much Claude Sonnet 5.6 thinks.

**Scope.** A job still on Claude Sonnet 3.7, or any Sonnet model that predates Claude Sonnet 4, migrates by the Claude Sonnet 4 steps. An agent running on Claude Managed Agents is a different case, with separate steps for moving it to a new model.